A developer at a freight insurer wrote cleanup logic for her onboarding job. Whenever a request to give Claude a new service login is rejected over a bad value, the job searches for a half-saved record and tries to delete it before retrying.

That step is unnecessary with the Claude Tag API, which is in beta and restricted to Claude Enterprise organizations. Adding a credential to a Bundle with `POST /credentials` takes `display_name`, `allowed_hosts`, `auth` and optionally `path_prefixes`. When the API refuses even one of those fields, nothing from the request is stored.

Suppose `display_name` is blank while the hosts and the secret are valid. No partial credential is left in the Bundle. She can remove the cleanup for refused fields, correct the bad value, and send the complete request again.